Before signing, a finance chief asks the contracts manager whether the data addendum fits with the main deal, and where the supplier will actually keep the information. The addendum names no countries.

The compliance-check skill in Anthropic's legal plugin lists five practical considerations for a Data Processing Agreement (DPA). Its liability provisions should align with, or at least not conflict with, the main services agreement. Its term should align with the services agreement. Processing locations should be specified and acceptable. Specific security standards or certifications, such as SOC 2 or ISO 27001, should be required. Insurance coverage for data processing activities should be adequate.

The missing countries match a common issue the skill flags: without specified locations, data could be processed anywhere. Its standard position is to require disclosure of processing locations. The skill is not legal advice, so counsel reviews the result.